A business analyst sends a veteran invoice clerk a blank document titled "Everything you know about exceptions" and gets back three vague lines. He needs that knowledge to test an agent and doesn't know how to draw it out.

Anthropic's article "Don't let infrastructure slow down your agent build" names expert judgment as the main dependency for agent evals and describes this difficulty: experts can rarely put years of career judgment into words on request.

What they can do is react to a concrete case. In the article's hypothetical accounts payable example, the team looks at a specific exception (an invoice that doesn't match its purchase order or goods receipt), reads what the agent concluded, and says "that's wrong, a small overage from this supplier is always the freight surcharge." The analyst can drop the blank document and show the clerk individual cases with the agent's conclusions.